**Continuing or finishing after a goal check**

Claude sometimes starts another turn on its own during a Claude Code `/goal`, steered by a short explanation from the model that checks your completion condition. That happens when the check returns "not yet met". The goal can also disappear by itself, leaving a transcript record that it was achieved or that it stopped at a limit in its condition, such as `or stop after 20 turns`. The verdict behind both of those records is "met".